Chiara's Claude Code plugin consists of a single skill. Its `SKILL.md` file sits at the top of the plugin folder, and she would like to leave it there without creating a subfolder for one file.

Claude Code 2.1.221 (August 4, 2026) made that layout straightforward. The release changed plugins to accept `"."` as a `skills` path, where the dot stands for the plugin root. Chiara sets her plugin's `skills` path to:

```
"."
```

The same release updated the validation error for a root-level `SKILL.md` so that it suggests using the plugin root. An author who hits that error on 2.1.221 or later is pointed toward this fix in the message itself.